**We tagged `secrets-vault--v2.1.0` with plain `git tag` but forgot to bump `version` in `plugin.json` at that commit. Won't plugins that require `~2.1.0` reject it, since Claude Code reads the manifest?**

No. When Claude Code resolves a plugin dependency from a git tag, its constraint checks use the version in the tag, not the `version` field in `plugin.json`. That holds even when `plugin.json` at the tagged commit is behind, so dependents requiring `~2.1.0` are checked against `2.1.0`.

The manifest's version does matter elsewhere: for dependencies with an `npm`, `archive`, or `command` source, the `version` in the dependency's `plugin.json` is the one checked. Release tags are also meant to match that commit's `plugin.json`, and `claude plugin tag` builds the tag name from the manifest, which avoids the mismatch.